**Q: I inherited a Claude API agent with dozens of workflow instructions, and I've been asked to make it cheaper. How can I tell which instructions do anything before I start deleting?**

Run an engagement census on the transcripts you already have. The idea is to list each scaffold instruction (the prompt text that tells the agent how to work), identify the artifact it demands, and count how often that artifact shows up. Typical artifacts are:

- plan-file writes
- forced reasoning blocks
- capped or repeated reads
- test suite runs after each edit
- narration phrases

The counts show which instructions the model acts on in your runs. Do this before editing, and subtract the prompt's own occurrences of each marker so that the instruction text isn't counted as behavior.